**Q: Our Claude Enterprise MCP tunnel is managed through Argo CD. How do I get the setup step to run again?**

Change the `setup.skip` value to `false` and then start a full sync:

```yaml
setup.skip: false
```

If you use your own certificate authority (CA), return `setup.skip` to `true` afterward. Throughout the rerun, keep the `mcp-tunnel` Secret, since it can hold a CA that is already on the tunnel and that setup keeps.

Two conditions limit this. Setup doesn't run when your certificate option is your own server certificate, and a research preview tunnel in claude.ai can follow these steps only on release 3.0.0 or later.